Anyone planning to display source links beside an agent's replies should know that Claude's Managed Agents returns `agent.message` events without citations, even when search results were configured correctly. The configuration is required regardless. Every `search_result` block (a passage of your content with its source and title) delivered in a tool result must contain this field, turned on as shown:

```json
"citations": { "enabled": true }
```

Omitting it isn't an option in Managed Agents, and including it doesn't change what `agent.message` contains.